**My MCP use case has no person clicking through a browser login. It's one service calling another, and later our company wants to manage access centrally. Where should I look?**

Look at the Authorization Extensions of the Model Context Protocol (MCP). They cover two cases, machine-to-machine authorization and enterprise-managed authorization, which match your service-to-service calls and your company-managed access respectively.

The basic MCP authorization flow, which follows OAuth 2.1 and applies to HTTP-based transports, describes a different situation. There the MCP client acts on behalf of a user, who logs in and consents in a browser before the authorization server issues an access token for the MCP server.